**I set a time limit on our Linux SSH host for Claude Desktop remote sessions. How do I check that it took effect?**

After writing `/etc/claude-desktop-ssh/settings.json`, the file that limits how long Claude Code engines run with no Claude Desktop connected, connect once from Claude Desktop and wait a minute. Then run this in a terminal on the host as the SSH user:

```bash
for log in ~/.claude/remote/run/*/remote-server.log; do echo "$log"; grep '\[Server\].*claude-desktop-ssh/settings.json' "$log" | tail -n 1; done
```

You get one result per device that has connected: the last line that the device's remote server logged about the file. Disregard any line older than the moment you wrote the file. For a 60-minute limit, success reads `sets an unattended limit of 60 minutes`. Each connecting device needs Claude Desktop 6.6395.0 or later.